**Handoff memo: who does what to let our GitHub Actions jobs call Claude**

To: Priya (repository maintainer) and Marco (Anthropic organization admin)

We are adopting Workload Identity Federation (WIF). Under WIF, a workflow swaps the identity token that GitHub signs for a short-lived Anthropic access token and calls the Claude API with it. The setup has a GitHub half and an Anthropic half, and each needs different access.

**Marco: the Claude Console.** Three resources have to exist in our Anthropic organization: a federation issuer (the registration of GitHub as a token signer), a service account (the rule's target), and a federation rule (which decides what runs can authenticate). One wizard builds all three. Open the Workload identity page at `platform.claude.com/keys/workload-identity`, click **Connect workload**, and pick the **GitHub Actions** tile. Confirm first that you are permitted to create service accounts, federation issuers and federation rules, since the setup requires all three permissions.

Please also send Priya our Anthropic organization ID, which is a prerequisite. The Console displays it on the Organization page, `platform.claude.com/settings/organization`.

**Priya: the repository.** You need to be able to edit workflow files and grant `id-token: write`. GitHub hands an identity token only to a job that explicitly asks for one, so a job without this permission has nothing to exchange. Add the block below:

```yaml
permissions:
  id-token: write
  contents: read
```

It can sit at the top of the file, where it covers the whole workflow, or under a single job. Only our `call-claude` job talks to the Claude API, so placing it on that job is enough.